Meeting content can feed agentic workflows in Claude Cowork: summaries and action items from AI Companion, together with transcripts and smart recordings. To bring these in, a user opens Claude's settings and adds Zoom from the connector directory. The integration that supplies them is Zoom's MCP (Model Context Protocol) connector, whose launch Anthropic's April 9, 2026 announcement reported.